**Q: I'd like to see which tags were added to a workspace. Does the Compliance API activity feed list them?**

It does not. Tag keys and values are never recorded in a `platform_workspace_updated` activity, the record that GET `/v1/compliance/activities` returns for a workspace update. What you get is a count. An entry in the `updates` array whose `type` is `tag_count` holds the number of tags before the change in `previous_value` and the number after it in `current_value`, each as a decimal string:

```json
{
  "type": "tag_count",
  "previous_value": "2",
  "current_value": "3"
}
```

This example shows a workspace going from two tags to three, without revealing what any tag says. Convert the strings to integers before comparing them numerically.